"I asked Claude to test my app from the project, and I can't see a phone screen anywhere," a student developer writes to his study group. He has been staring at the main project conversation.

The device is shown elsewhere. When Claude tests an iOS app from Projects in Claude Code Desktop, using Remote Control to work on the Mac, it does the testing in a separate session called a thread. Once the thread appears in the conversation, he clicks it. If the iOS Simulator pane, the live view of the simulated device, still isn't visible, he opens the **⋯** menu in the thread's header and selects **iOS Simulator**.

This flow needs Claude Desktop v19.28495.0 or later. The pane is a public beta on macOS for Pro, Max, Ultra, Team, and Enterprise plans, excluding Enterprise organizations with a HIPAA configuration enabled and third-party provider setups.